The diagram Claude drew for Mei, an apprentice electrician studying how current divides across parallel branches, has the right content but is hard to read. The panels are squeezed together and the labels crowd the lines. She is about to abandon the chat and rewrite her question from scratch.

A short follow-up is the better first move. The drawing is an inline visual, a graphic that Claude builds as part of its answer in the conversation. If one comes back cramped, asking Claude to clean up the formatting usually fixes it on the next turn.

Mei can reply in the same chat: "This looks cramped. Please clean up the formatting." The fix is usual rather than guaranteed, so she should look over the new version when it arrives before she goes on with her questions about parallel circuits.